**I'm scripting our Claude CMEK setup and we already have a key ring. Do I still run both creation commands?**

No, the key ring command is needed only when you have no ring to reuse. For customer-managed encryption keys (CMEK) with Google Cloud KMS, that optional gcloud CLI step is:

```bash
gcloud kms keyrings create <your-keyring-name> \
  --project=<your-project-id> \
  --location=<region>
```

In your case, go straight to creating the key:

```bash
gcloud kms keys create <your-key-name> \
  --project=<your-project-id> \
  --location=<region> \
  --keyring=<your-keyring-name> \
  --purpose=encryption \
  --protection-level=hsm \
  --labels=anthropic-org-<ORGANIZATION_UUID>=true
```

Here `<region>` is the key's location, such as `us-east5`, and `<ORGANIZATION_UUID>` is your Anthropic organization ID in lowercase. Omitting `--protection-level=hsm` produces software protection, though Anthropic strongly recommends HSM.